**Troubleshooting: MCP tool name problems**

Errors in tool invocation were among the reasons for SEP-986, a Model Context Protocol (MCP) proposal created on 2025-07-16 and now in Final status. MCP had no standard tool name format, and implementations differed in separators, casing and character sets, which could also cause confusion and complicate documentation and automation. The checks below use the format the proposal defined. It does not reflect later protocol changes, so the current MCP specification and its changelog are authoritative.

**Check the characters.** Compare the name with the allowed set: uppercase and lowercase ASCII letters (A-Z, a-z), digits (0-9), underscore (`_`), dash (`-`), dot (`.`) and forward slash (`/`). A name such as `résumé_parse` falls outside it because `é` is not an ASCII letter, and `search#all` falls outside it because of `#`.

**Check the casing.** Tool names are case-sensitive. A reference to `data_export_v2` does not name the tool `DATA_EXPORT_v2`.

**Check for duplicates.** Tool names SHOULD be unique within their namespace. If two tools in one namespace are both called `list`, rename at least one, for example to `admin.tools.list`.

**Check whether the tool was renamed.** The format is not backwards compatible for tools whose names contain disallowed characters or exceed the length limit, so such a tool may have taken a new name. To limit disruption, the old name SHOULD remain supported as an alias, a second name for the same tool, for at least one major version, with a deprecation warning. Switch callers to the conforming name when that warning appears.